To spend less of your usage limit when reopening a Claude Code session, continue from a saved background summary if the resume dialog offers one. The option that does this is labeled **Resume from summary**. Note the side effect of choosing **Don't ask again** in that dialog: it switches off a different one as well, "Resume this conversation?", which shows a 5-hour usage limit estimate.